Priya edits documents for an engineering firm. Her colleagues keep telling their AI agent to "write more clearly," and nobody agrees on what that means. She would prefer to point the agent at a recognized style with a name, and she wants to know which ones come ready to use.

The listing for Writing Skills, a plugin in the Claude marketplace, names five such styles: plain language, ASD-STE100, AP journalism, GOV.UK and Orwell's rules. It calls them measurable frameworks, which sets them apart from the plugin's other category, its 7 character voices.

Priya should note the count. The plugin has 9 measurable frameworks, so the five named ones are only part of that group. Frameworks and voices together make 16 writing-style skills for AI agents, supplied as portable SKILL.md files. She can check the listing at claude.com/marketplace/plugins/writing-skills.